Before his agency lets a third-party tool near client ad accounts, Tomasz, the operations lead, wants to know who built it and whether anyone has confirmed the developer is who they say they are.

For the Adspirer Social Ads plugin in the Claude marketplace, the listing answers both questions. It is made by Adspirer, and its developer tier is Verified. Verified plugins come from developers whose identity Anthropic has verified, so the badge is a statement about the developer's identity.

The listing also files the plugin under three categories: Marketing, APIs and Finances. The plugin runs Meta Ads (Facebook and Instagram) and TikTok Ads from Claude through Adspirer's hosted Social Ads MCP server. Tomasz can note the maker, the Verified tier and those categories in his review of the tool.